**`claude plugin validate`**

`claude plugin validate` is a Claude Code command that checks a plugin folder for syntax and schema errors on your own machine. Give it the folder's path:

```bash
claude plugin validate ./expense-reports
```

When the manifest (`.claude-plugin/plugin.json`) and the component files parse, it prints `✔ Validation passed`. When they don't, its output names the field you need to fix. Run it before pushing the plugin to GitHub.